401 responses partway through an admin session with the Claude `ant` CLI call for a two-stage fix. First repeat the export shown below to replace an expired token. If that doesn't stop the errors, repeat whichever `ant auth login` command started the session and follow it with another export.

```bash
export ANTHROPIC_AUTH_TOKEN=$(ant auth print-credentials \
  --profile admin --access-token)
```

These steps are manual because the token has a short life and gets no renewal inside `ANTHROPIC_AUTH_TOKEN`.